On demo day for a board-game rules explainer, the first café owner to try connecting a Claude organization bounces back with `access_denied`. The founder starts drafting a message asking the owner to check her permissions.

The app's own setup deserves the first look, because two causes of this error in linked billing (beta on Claude Platform) belong to the developer.

**Who can link.** If this setting reads "only" after the developer's organization name, nobody at all can link the app. The fix is on the app's **Settings** tab: select **Any Claude user**, then click **Save changes**.

**Test users.** If the app isn't live and the café owner is missing from its **Test users** list, the button that returns her to the app produces the same error. The founder either adds her as a test user or publishes the app.

Once both check out, questions about her account and role make sense.